A backend engineer named Tobias finishes a long Claude Code session in the cloud and wants to pass it to his reviewer. The **Share** button at the top is grayed out, with the text "Sharing is disabled by your organization." He can't change this from his own account.

The switch belongs to an Owner of his claude.ai organization. Tobias should ask one to open **Organization settings > Data and privacy** at claude.ai/admin-settings/data-privacy-controls and turn on **Share cloud sessions**. That setting controls whether members can hand out links to their Claude Code sessions.

One caveat is worth passing along with the request: under some compliance configurations, sessions remain unshareable even after the Owner enables the setting. If that applies to Tobias's organization, flipping the toggle won't give him a link.